Which Claude Compliance API calls need handling for a transcript page that is too large to read? Just one. The remote (cloud) session transcript endpoint does not return that error, and neither do the session lists. It can arise only when reading a page of a very large local session, one run on a user's machine, through `GET /v1/compliance/apps/sessions/local/{session_id}/messages`. There the 400 response carries the code `transcript_page_read_limit_exceeded`.